Every time Devon's deployment job tries to change the bucket that his retail company's Google Cloud project uses for Claude, it gets HTTP `403`. The job authenticates with the company's Admin API key.

The key type explains it. The Claude API's beta Update Google-Managed Project Data Controls endpoint requires a credential that identifies a user or a service account, and an Admin API key gets a `403` error. Two kinds of credential work:

- an OAuth access token with the `org:admin` scope
- an organization-scoped API key belonging to a user or service account whose organization role can update these controls, which the `admin`, `owner` and `primary_owner` roles can

Devon switches the job to an organization-scoped key owned by a service account with the `admin` role, stores it in `ANTHROPIC_API_KEY`, and sends it as a bearer token:

```bash
-H "Authorization: Bearer $ANTHROPIC_API_KEY"
```